**`@Claude what can you access from this channel?`**

This question, sent in a new Slack thread, confirms whether a connector applied to a Claude Tag channel took effect:

```
@Claude what can you access from this channel?
```

If Claude's answer lists the service, the fix worked. The thread should be new because an existing thread isn't told about a connector added after it started. The connector still works in the older thread, provided the request asks Claude to use the service by name.